Marking a project as private does not hide it from tag management in the beta Admin API for project tags. A script can see which tags that project carries and can set or remove them like on any other project in the organization. Viewing tags, their value lists, and per-project tags takes `read:project_tags` on the Enterprise Admin API key; changing a project's tags or adding a value to a tag's list takes `write:project_tags`.